Two siblings compare notes over dinner. One works at an insurer on Claude Enterprise and pulls spend for each claude.ai project every month. The other builds a language-tutoring app in a Claude Console organization and wants the same kind of split between staging and production costs.

The second developer cannot copy the first one's report. Reports by claude.ai project and by project tag (a key-and-value label on a project, such as `cost_code` = `CC-4410`) exist only for Claude Enterprise organizations, where they are a beta feature with the header `analytics-usage-cost-2026-08-24`.

A Claude Console organization still uses the Usage and Cost Analytics API, but it breaks cost down by workspace instead. The type of organization therefore decides the breakdown: Claude Enterprise can group by project, project tag or both, and Claude Console groups by workspace.